**I've set spend caps in Claude Enterprise. Is there anything else I can do about cost, or is that the whole toolkit?**

Caps are only the ceilings. Four other levers determine how quickly your groups climb toward them in Claude Enterprise. The first is the default model and effort level, which most usage will run on. The second is organization instructions, which give soft guidance inside members' conversations. The third is customizations that enable reuse, namely skills (loaded only when a task calls for them) and Projects (shared instructions and files). The fourth is how members handle agentic work, such as scoping tasks and deleting Cowork scheduled tasks they no longer need. All four move spend before any cap is reached.